**I expected the `type` to say "RBACGroup" and the ID to be a plain number. What do they actually look like?**

Neither expectation matches Anthropic's example. `RBACGroup` is the name of the object that the Claude API's Get RBAC Group endpoint returns, but in the example response the `type` field holds the lowercase value `"rbac_group"`. The `id` is a string that begins with `rbac_group_`:

```json
{
  "id": "rbac_group_012rppKaSVsmTo6NqRDXQXNF",
  "type": "rbac_group"
}
```

That excerpt shows only two of the example's fields. The endpoint is `GET /v1/organizations/rbac_groups/{rbac_group_id}`, where `rbac_group_id` is the group's ID as a string, and the RBAC Groups API it belongs to is for Claude Enterprise organizations only.